**When `user_profile.program_status_updated` is sent**

`user_profile.program_status_updated` tells a subscribed webhook endpoint that a customer's Enterprise Frontier Safeguards (EFS) status might have changed on Claude Platform. Anthropic sends it in cases such as these:

- It approves a customer.
- It withdraws an approval.
- An EFS feature becomes `inactive`.
- The platform has ended EFS for a customer.

These cases are examples, not a complete list, and the event signals a possible change without confirming that one occurred.